**Troubleshooting entry: Claude Sonnet 4.6 computer use and the two Bedrock lists**

**Situation.** A developer plans a desktop automation on Claude Sonnet 4.6, checks the models that have the computer use tool on Amazon Bedrock, and cannot find it.

**Cause.** Amazon Bedrock and Amazon Bedrock (bedrock-runtime) are separate platforms for this tool, each with its own models on the Messages API.

On Amazon Bedrock, only Claude Opus 4.7 and Claude Haiku 4.5 have computer use in beta. The available models there are Claude Fable 5.1, Mythos 5.1, Fable 5, Mythos 5, Opus 5.5, Opus 5, Opus 4.8, Sonnet 5.5, Sonnet 5, and Haiku 5.5.

On Amazon Bedrock (bedrock-runtime), the beta covers five models: Claude Opus 4.7, Opus 4.6, Opus 4.5, Sonnet 4.6, and Haiku 4.5. The available models are Claude Fable 5.2, Mythos 5.2, Fable 5.1, Mythos 5.1, Fable 5, Opus 5.6, Opus 5.5, Opus 5, Opus 4.8, Sonnet 5.6, Sonnet 5.5, Sonnet 5, and Haiku 5.5.

**Fix.** Either use bedrock-runtime for Claude Sonnet 4.6, or stay on Amazon Bedrock with a listed model such as Claude Sonnet 5.5.

**Second check.** Claude Sonnet 4.6 needs the beta header `computer-use-2025-11-24`, as do Claude Opus 4.7, Opus 4.6, and Opus 4.5. With Amazon Bedrock's InvokeModel API, that value goes in the `anthropic_beta` array of the request body instead of in a header:

```json
{"anthropic_beta": ["computer-use-2025-11-24"]}
```

**Related mistake.** Claude Haiku 4.5 is in beta on both platforms but does not share that value. Its required beta header is `computer-use-2025-01-24`.